**Troubleshooting Claude Code in a dev container**

These entries apply to Claude Code running in a dev container, a Docker container that your editor connects to, including the reference example in the `anthropics/claude-code` repository.

*No prompt to reopen the reference repository in a container is on screen.* Check that both VS Code and the Dev Containers extension are installed and that the cloned `anthropics/claude-code` repository is open in VS Code. Running **Dev Containers: Reopen in Container** from the Command Palette is the alternative to clicking **Reopen in Container**. After the build finishes, press `` Ctrl+` `` for a terminal and run `claude` to sign in and start a session.

*The CLI will not accept `--dangerously-skip-permissions`.* Find out which user launched it. Claude Code rejects that flag when launched as root, so a container meant for unattended work needs a non-root `remoteUser`. For an image whose non-root account is `node`, `devcontainer.json` would contain:

```json
"remoteUser": "node"
```

Use the flag only with trusted repositories and with outbound network restrictions; a malicious project can still exfiltrate anything accessible in the container, including credentials in `~/.claude`.

*There are too many prompts, but skipping review altogether goes too far.* Auto mode fits this case. It reduces prompts without disabling safety checks, because a classifier reviews actions before they run.

*It is unclear which reference file holds a setting.* Look in `devcontainer.json` for volume mounts, `runArgs` capabilities, VS Code extensions and `containerEnv`, the environment variables applied in the container. Look in the `Dockerfile` for the base image, the development tools and the Claude Code install.